A vendor sells a white-label restaurant-reservation agent, and each client chain reaches Claude through whichever cloud it already uses. Before trimming requests to just the diner's newest message, the vendor needs to know where that works.

The feature is message threads, which keep a conversation on the server for a short time so that later Messages API requests skip the history. Four platforms offer it, and it is in beta on all four:

- Claude API
- Claude Platform on AWS
- Claude Models on Google Cloud (Anthropic managed)
- Microsoft Foundry

A thread uses the `thread` parameter, and every request of the thread carries the beta header `message-threads-2026-08-12`. No listed platform has the feature past beta, so the vendor's notes to clients should label it beta whichever of the four a chain uses.